A brewery's recipe agent spent two years collecting notes on lagers. The brewery is now launching a cider line, and the developer has started copying useful fermentation notes by hand into a clean collection so that the two subjects stay apart.

Copying isn't needed. A Claude Managed Agents session can have both memory stores attached (memory stores, in beta, keep information across sessions). When a store has grown past its useful scope, attach it with `read_only` access and attach a fresh store for new content. The agent consults lager and cider notes alike, but everything it writes goes to the cider store, which has its own 10,000-memory limit. One platform condition applies: on Claude Platform on AWS and on Claude Models on Google Cloud (Anthropic managed), sessions on self-hosted environments can't use memory stores.